In MCP Apps, an optional extension to the Model Context Protocol (MCP), a `ui://` resource is a user interface template that a server declares in advance and that tools reference through metadata. SEP-1865, the proposal created on 2025-11-21 and now Final, gave three reasons for this model. Hosts can prefetch a template before the tool executes, which improves performance. Presentation (the template) stays separate from data (the tool results), which makes caching easier. The UI resources are also open to security review. SEP-1865 records the design as accepted, and the current MCP specification governs requirements.